**Q: I've shipped plenty of API integrations and now want to connect our application to AI using MCP. Who is allowed to build on it, and where is the reference material?**

Anyone can build on it. The Model Context Protocol (MCP), an open standard that defines how LLMs communicate with external systems, is open-source, so anyone can adopt it to connect AI to applications. Anthropic's October 31, 2025 article on MCP points builders to two resources. The Model Context Protocol documentation walks through how to build with MCP. The Model Context Protocol quickstart has working examples that you can modify for your needs, which gives you running code to adapt rather than a blank file.